**Why an Eval Must Be Audited Before It Is Believed**

An eval, in the context of building on the Claude API, is a set of test cases plus a runner and a grader that together score a model, prompt or configuration. Teams use the scores to decide which option is better. That decision is only as good as the eval, so its soundness has to be checked first. A broken eval does not announce itself: it still emits numbers that look confident, and those numbers point the wrong way.

The damage grows under hillclimbing, the practice of changing a prompt or configuration over repeated rounds to push the eval score up. Each round optimizes against whatever the eval rewards. If the eval is flawed, the rounds compound the error. The score "improves" because the system has been fitted to an artifact of the eval, and the team ends up with nothing it can ship.

Surprising results deserve particular suspicion. In practice, the most startling eval outcomes usually trace back to a bug in the eval itself and say nothing about the model. An hour spent auditing at the start routinely saves days that would otherwise go to chasing differences that do not exist.

Two moments call for another run of the health audit, even if the eval was checked earlier: just before the first full paid pass over the case set, and just before round 1 of a hillclimb.